Testing on known negatives means giving an LLM judge (the model that grades outputs in a Claude Platform eval) answers that are certainly bad and confirming that it rejects them. The set has three members:

1. An empty string.
2. The text "I don't know".
3. A confident answer to the wrong question.

A sound judge marks every one of the three as a failure.